In a headless run the pop-up question tool is unavailable, and in an interactive run a person may skip a question. The code-modernization plugin's `modernize-preflight` command handles both cases the same way: the question is still recorded and is marked "an open item the human must fill in". Questions that did get a reply are recorded with the person's exact words, so that no caveat is lost to paraphrase. All five questions from Check 0, the command's step for asking the human, end up in the **Answers** section of `PREFLIGHT.md`.